The client ID is definitely correct, the engineer behind a theater's seat-upgrade email writer insists, having compared it with the Azure portal three times. Yet Anthropic keeps turning down the service's Microsoft Entra token. The value is right, but it is listed under the wrong claim name.

Her federation rule, the Workload Identity Federation record that names the claims a token needs before it is exchanged for Claude API access, matches on `azp`. The decoded token shows `ver` as `1.0`. A v1.0 token places the calling identity's client ID in `appid`, and `azp` and `appid` never appear in the same token. A rule matching a claim that the token lacks never passes, so an `azp` match rejects every v1.0 token.

Renaming the claim fixes it:

```json
"claims": { "appid": "<CLIENT_ID>", "tid": "<TENANT_ID>" }
```

Matching on `oid` also works, since its value is the same in v1.0 and v2.0.